The `inject` method of `TraceContextTextMapPropagator` writes the active OpenTelemetry span's `traceparent` into a headers dict. In Python, it is how trace context reaches the Claude API when the Anthropic SDK is not making the request, as with raw HTTP or another client. The class is imported from `opentelemetry.trace.propagation.tracecontext`, and it is instantiated with no arguments.

```python
import os

from opentelemetry.trace.propagation.tracecontext import TraceContextTextMapPropagator

headers = {
    "x-api-key": os.environ["ANTHROPIC_API_KEY"],
    "anthropic-version": "2026-10-21",
    "content-type": "application/json",
}
TraceContextTextMapPropagator().inject(headers)
```